**Field reference: the `mcp_oauth` credential in Claude Managed Agents (Ruby SDK)**

`mcp_oauth` is the `auth` type for storing an OAuth credential in a Managed Agents vault, the object that holds credentials for MCP servers. The Ruby SDK exposes vaults under `client.beta.vaults`. The example values here are for Slack.

| Key in `auth` | Example value |
|---|---|
| `type` | `"mcp_oauth"` |
| `mcp_server_url` | `"https://mcp.slack.com/mcp"` |
| `access_token` | `"xoxp-..."` |
| `expires_at` | `"2026-04-15T00:00:00Z"` |
| `refresh` | A nested hash, described next |

| Key in `refresh` | Example value |
|---|---|
| `token_endpoint` | `"https://slack.com/api/oauth.v2.access"` |
| `client_id` | `"1234567890.0987654321"` |
| `scope` | `"channels:read chat:write"` |
| `refresh_token` | `"xoxe-1-..."` |
| `token_endpoint_auth` | `{type: "client_secret_post", client_secret: "abc123..."}` |

The client secret sits three hashes deep: `auth` contains `refresh`, which contains `token_endpoint_auth`, which contains `client_secret`.

**Storing the credential.** With the full hash assigned to a variable named `auth`, the call takes the vault's ID as its leading positional argument:

```ruby
credential = client.beta.vaults.credentials.create(
  vault.id,
  display_name: "Alice's Slack",
  auth: auth
)
```

**Replacing the tokens.** After a token refresh, for example, the credential is rotated with `update`, using a shorter hash that carries the type, the new access token, its expiry and the new refresh token:

```ruby
client.beta.vaults.credentials.update(
  credential.id,
  vault_id: vault.id,
  auth: {
    type: "mcp_oauth",
    access_token: "xoxp-new-...",
    expires_at: "2026-05-15T00:00:00Z",
    refresh: {refresh_token: "xoxe-1-new-..."}
  }
)
```

The two methods treat the vault ID differently. `create` receives it positionally. `update` gives the positional slot to the credential ID and receives the vault as the keyword `vault_id:`.